Priya, a marketing lead, submitted a request for new design software last week and has heard nothing since. She wants to know where it stands and who is holding it. She also signs off on her own team's spending and suspects that a few items are waiting on her.

Both questions fit the Zip plugin for Claude, which connects Claude to a user's account in the Zip procurement platform. With it, a user can check the status of purchase requests, see who has approved them and see what is still pending. A user can also review their own pending approvals. Priya could ask Claude, "Who has approved my design software request, and what is still pending?" and follow with, "What approvals are waiting on me?" The plugin answers with her own data and her own Zip permissions.